**Q: Out of usage credits. Does Claude Code's retry watchdog keep hammering the API?**

From Claude Code v2.1.239 on, it stops in one specific situation. `CLAUDE_CODE_RETRY_WATCHDOG` is the environment variable that unattended sessions set to `1` to keep retrying `429` and `529` capacity errors. With it set, Claude Code gives up on a request outside fast mode when usage credits are exhausted. The case is defined by the response: an out-of-credits `429` that carries neither the `anthropic-ratelimit-unified-overage-status` header nor the `anthropic-ratelimit-unified-representative-claim` header. When both headers are absent from that `429`, the watchdog stops retrying the request.